**Switching a run from pressure to a 60-second budget**

Giving a lead-and-helpers agent team 60 seconds on its shared clock, in place of a prompt sentence saying that time matters, takes a one-line change in the Claude Cookbook's Python notebook "Multi-agent teams under latency pressure and budgets". The smoke test ships with the pressured call active and the budget call commented out, so you swap the two. With `QUESTION` holding your task prompt, pass `latency_budget_seconds=60` to `run_team` for the budget and `latency_pressure=True` for pressure.

```python
result = await run_team(QUESTION, latency_pressure=True)
# result = await run_team(QUESTION, latency_budget_seconds=60) # the budget arm instead
```